A restaurant group's rollout plan has one task per brand: visit each Claude organization and switch on access to its event history. The group is on Claude Enterprise, with some brands in claude.ai and a reservations bot in Claude Console.

One task is enough. The Compliance API, whose Activity Feed carries those events, is enabled at the parent organization, the single top-level organization of a Claude Enterprise tenant. The setting cascades to every linked organization beneath it, both claude.ai and Claude Console.

Who acts depends on Centralized Management. Without it, the primary owner enables the Compliance API on the API settings page in claude.ai (**API** under **Organization settings**). If the parent organization is enrolled in Centralized Management, a parent organization owner enables it instead on the API keys page of admin.claude.com (`admin.claude.com/api-keys`).